Amara manages a team that sells solar installations. Total deal count in GoHighLevel looks healthy, yet she suspects that some quotes went out long ago and nobody has touched them since. She wants to know which ones, and why they have not moved.

The `find-stuck-deals` skill in the Sales Pipeline for GoHighLevel plugin, a MakeBox plugin for Claude, is built for this question. It finds GoHighLevel deals that have stayed in one stage too long, a stage being one step of the sales pipeline, and it explains what holds each of them. The skill is meant for moments when someone asks what is stuck, stalled, old or forgotten in the pipeline. With the plugin added, Amara could ask Claude, "What's been forgotten in our pipeline?" and get both the deals and an explanation for each.